**Which parts of a Claude cookbook notebook are mandatory?**

Three parts of a cookbook notebook carry the label "Required": its Introduction, its Prerequisites & Setup, and its Main Content. A Conclusion carries a different label, "Recommended". This three-to-one split comes from the cookbook-audit skill in the anthropics/claude-cookbooks repository on GitHub, a set of instructions used whenever a review or audit of an Anthropic Cookbook notebook is requested.